While preparing for a quarterly call, Hana notices that one fund in a client's portfolio carries a flag. The client is certain to ask about it, and she needs to understand the reason first.

For this, the BlackRock Advisor Center plugin for Claude offers the `portfolio-observations-and-opportunities` skill. It reviews four kinds of material: the portfolio opportunity checks that were returned, fund-health details, Funds to Explore, and approved follow-up links. Among the requests it is used for are asking to show opportunities and asking why a fund is flagged. Hana's question is the second kind, so she can ask why the fund is flagged, and a separate request to show opportunities would call on the same skill.